# Questions and Answers: Implementing `IZoomVideoSDKDelegate`

These answers follow the video-sdk/linux skill for the Zoom Video SDK for Linux, found in the partner-built Zoom plugin of anthropics/knowledge-work-plugins.

**What is the delegate for?**
It is the class through which the SDK reports events. You subclass `IZoomVideoSDKDelegate` and register an instance on the SDK object with `video_sdk_obj->addListener(new MyDelegate())`. Typical handlers are `onSessionJoin()`, `onSessionLeave()`, `onUserJoin` and `onError(ZoomVideoSDKErrors errorCode, int detailErrorCode)`.

**Can I override only the callbacks I use?**
No. The skill warns that the interface has many pure virtual methods, roughly 90, and that every one must be implemented. Callbacks you don't need get an empty `{}` body.

**Which stubs are involved?**
Sharing contributes `onUserShareStatusChanged`, `onShareContentChanged`, `onFailedToStartShare` and `onShareSettingChanged`. File transfer adds `onSendFileStatus` and `onReceiveFileStatus`. There are also network status and annotation callbacks, along with `onAudioLevelChanged`, `onSpokenLanguageChanged`, `onChatPrivilegeChanged` and `onSpotlightVideoChanged`, and many more for live stream, subsession and broadcast. Two of the skill's stubs look like this:

```cpp
virtual void onShareSettingChanged(ZoomVideoSDKShareSetting) override {}
virtual void onSendFileStatus(IZoomVideoSDKSendFile*, const FileTransferStatus&) override {}
```

**Where is the full list?**
It is in `zoom_video_sdk_delegate_interface.h`. The skill points there rather than to its own partial list because callbacks vary by SDK version.

**Will my delegate survive an SDK upgrade unchanged?**
Possibly not. Across versions, new callbacks appear, older ones may be removed, and method signatures may change, so the skill says to always check that header when upgrading.